# Briefing: the timestamps on a Claude Tag Slack channel

**Subject.** The `anthropic_beta_claude_tag_slack_channel` data source in the Anthropic Terraform provider (public beta) returns five read-only attributes: `created_at`, `settings`, `slack`, `sources` and `updated_at`. Its inputs are the optional arguments `betas`, `find_one_by`, `id` and `include_inherited`. This briefing covers the two time values, both of which are strings.

**`created_at` is stable.** It gives the time the channel was set up for Claude Tag, whichever route was used. As long as the channel's `id` does not change, `created_at` does not change either.

**`updated_at` is a prompt to look again.** It gives the time that Claude Tag's record of the channel last changed. Three points govern how to read it:

- Every change to a setting moves it.
- It can also move when something changes that no response holds, so a later value is not proof that a setting changed.
- Attaching or detaching a Bundle does not by itself move it.

**What follows in practice.** A later `updated_at` says to read the channel again. Comparing the new `settings` with the earlier ones is what shows whether a setting differs. An unchanged `updated_at` does not rule out a Bundle having been attached or detached.

```hcl
variable "channel_id" {
  type = string # starts with slch_
}

data "anthropic_beta_claude_tag_slack_channel" "example" {
  id = var.channel_id
}

output "channel_updated_at" {
  value = data.anthropic_beta_claude_tag_slack_channel.example.updated_at
}
```